**Q: A colleague says Resumable Messages is a Claude 5 thing only. We use Claude Opus 4.8 directly through the Claude API. Are we left out?**

No, Claude Opus 4.8 is supported. Resumable Messages, which let a long response pause and finish in a later request with a resumption token, are in beta on select models (header `resumption-2026-10-08`). On the Claude API, that means Claude Opus 4.8 and Claude 5 and later models.

Two caveats apply if your setup changes. A cloud platform might support fewer models than the Claude API does. Earlier models accept the request too, but they can pause only directly after a server tool call or result, so an accepted request isn't proof of full support.